**New admin here. I just added a connector for Claude Tag and the form closed. How can I tell it actually saved?**

Open **Organization settings > Claude Tag**, go to **Claude's access**, and look at the **Claude's connectors** tab. A saved connector shows up there, listed under either **Services** or **Custom hosts**, so check both groups.

A connector is Claude's own credential for one of your tools, such as a Datadog API key, which lets Claude act in that tool from Slack channels. Appearing in the list confirms the save, but it doesn't prove Claude can use the credential yet. One marked **Not enabled** is stored without any allow rule sending it, and it needs you to click **Enable** and confirm.